**Is there an example anywhere in the Python Agent SDK repo of a plugin that adds its own command? Which file should I open?**

Yes. The `anthropics/claude-agent-sdk-python` repository on GitHub, home of the Claude Agent SDK for Python, includes an example demo plugin with a custom command called the Greet Command. Its definition is a Markdown file at this path:

```
examples/plugins/demo-plugin/commands/greet.md
```

The file sits in the `commands` folder inside the `demo-plugin` directory. It opens with the heading "Greet Command" and describes itself as "a custom greeting command from the demo plugin." Everything after that is a short paragraph of plain-language instructions for what to do when a user runs the command.